Claude for Small Business is a plugin for Claude Cowork, made by Anthropic. It was built alongside QuickBooks, PayPal, HubSpot, Canva, DocuSign and other popular small business tools. The plugin connects Claude to the tools that owners already use and does back-office work. Lina Ochman, Anthropic's Head of U.S. SMB, wrote in an article dated September 10, 2026 that Anthropic launched it in May.